**Reading and writing tools in `memory_toolset_20261030`**

`memory_toolset_20261030` is the memory toolset shown by the `anthropic_beta_bedrock_agent` data source, which reads a Managed Agents agent on Amazon Bedrock in the Anthropic Terraform provider (public beta). Its tools fall into two groups. `memory_list`, `memory_read` and `memory_search` read. `memory_write`, `memory_str_replace`, `memory_append` and `memory_delete` write. The identifier of each tool appears in the `name` attribute of the toolset's `configs` entries.

```text
read:   memory_list, memory_read, memory_search
write:  memory_write, memory_str_replace, memory_append, memory_delete
```